**Missing folders and MCP servers in Claude Desktop remote sessions**

An added folder can stay listed in a WSL session, or an SSH session on a macOS or Linux host, yet go unused from the next start if its saved path is relative, begins with `//`, or has a leading or trailing space. On such SSH hosts, a folder whose real location the host can't report prevents the start altogether; begin a new session using paths without symbolic links. MCP servers from desktop settings are not started on an SSH host where the administrator allows only their own through Claude Code's `managed-mcp.json`. All three were breaking changes in Claude Desktop v3.1623.0 (2026-10-20).